**Our policy helper is in the managed settings file, yet it never fires on machines that get server-managed settings. I thought the helper always won?**

It doesn't. When server-managed settings deliver the policy at launch, they take precedence over the source that names `policyHelper`, and Claude Code skips the helper.

That can change mid-session. If a later settings fetch reports that the server-managed settings were removed, Claude Code runs the helper right then instead of waiting for the next launch, and the helper's output governs the remainder of the session. Should that run fail, the session ends with the same message you would see from a failed startup run. Keep the helper working even on machines where it normally sits idle, since removing the server-managed settings will trigger it.